Customers of a veterinary booking service keep copying appointment lists into Claude by hand, then returning to the booking app to reschedule. Tobias, the service's backend developer, wants Claude to look up and move appointments itself.

That need calls for an MCP connector in his Claude plugin. A plugin should include one when Claude needs to read from or act in the developer's product or data, and Tobias needs both: reading appointments and changing them.

The connector points at a remote MCP server, which Tobias builds and hosts himself and which holds his tools. Because those tools would act on each clinic user's own account, the server also needs OAuth sign-in, which belongs in the design whenever the tools act on the user's own account. His plugin then references the server by its URL.